Which of the four Claude models behind a furniture-assembly help widget can run on Amazon Bedrock with nothing stored? The developer has been guessing from model names and wants a real answer for this AWS account.

Amazon Bedrock can report it. For zero data retention (ZDR) offered to end customers, send the request under "Check a model's effective mode and allowed modes" in AWS's data retention guide for each model. It exists only on the `bedrock-mantle` endpoint. Read `allowed_modes` in the result: when `none` is among the values, the account can use that model with ZDR.

When `none` is absent, keep the current retention mode and contact the Anthropic account team. A model that isn't found may be offered only on `bedrock-runtime` and gets tested after the mode is set. If the account or project serves Claude Fable, don't change the mode at all.